Before writing a script that will ship inside a Skill for the Claude API, an author should compare its imports with the packages that come pre-installed. Anything absent from the environment cannot be added once execution starts, so the script has to manage with what is there. The reference to check for Agent Skills is the list of available packages in the code execution tool documentation.